To show what a month of social posting looks like for a small service business, Anthropic's small-business plugin includes a July run for a sample HVAC shop. The owner says the company has gone quiet on Facebook, and the run proceeds through a content calendar, Canva design generation and copy matched to how the owner talks. The shop is Okonkwo Mechanical, and the run is the worked example `okonkwo-campaign.md`, filed with the social-content-engine skill in the anthropics/knowledge-work-plugins repository on GitHub.